Suppose a chat application on the Claude API raises effort for hard turns and leaves it low for routine ones, without breaking the prompt cache. It does this through per-message effort. If the team then wants shorter waits by disabling thinking, the two plans can conflict: thinking off and up-front thinking off are both settings that may not work together with per-message effort. The specific combination needs verifying before the design depends on both.